**`UserPromptSubmit operation blocked by hook` in Code Mode**

`UserPromptSubmit operation blocked by hook`, seen in Claude's reply where you expected output from code, means that your `UserPromptSubmit` hook received that output as a prompt and blocked it. The message relates to Code Mode, the experimental Claude Code feature in which Claude writes JavaScript that makes tool calls. Sometimes Claude reports only the reason that the hook gave, and then you should ask it to quote the message it received. These hooks don't receive code output on v2.1.328 or later.